**I seem to remember that rebooting a desk phone through the Zoom Phone API is a POST to the device's own reboot path. Is that right, and is syncing done the same way?**

Your memory of the reboot call is correct: it is `POST /phone/devices/{deviceId}/reboot`, with operation ID `rebootPhoneDevice`. Syncing deskphones is also a POST, but its path carries no device ID. It is `POST /phone/devices/sync`, operation `syncPhoneDevice`.

The Zoom plugin in Anthropic's knowledge-work-plugins repository lists both under the Phone Devices tag of its Zoom Phone API reference. The same tag also holds `GET /phone/smartphones` (`ListSmartphones`), which lists smartphones on a path outside `/phone/devices`. The base URL for all three calls is `https://api.zoom.us/v2`.